A Console Admin API key is one credential that a Claude Console organization can send to the Usage and Cost Analytics API, the beta API that reports historical token usage and cost. Another Admin API credential is accepted as well, for example an access token with the `org:admin` scope. The credential for this API depends on organization type, and these options are the ones for Claude Console organizations.